A newly hired paralegal has been asked to help with first-pass review of confidentiality agreements and wants to know what sorts of terms usually get examined. The nda-review skill in Anthropic's commercial-legal plugin, from the claude-for-legal GitHub repository, gives examples of the checks that a team's NDA playbook typically covers: mutuality, term length, survival period, carveouts, governing law, restrictive covenants and fee-shifting.

These seven are examples and not built-in positions. The skill does not ship with default positions on NDA terms, so the paralegal will find what her team actually accepts on each of them in the playbook in `~/.claude/plugins/config/claude-for-legal/commercial-legal/CLAUDE.md`. Claude is told to confirm each check against that file before classifying an NDA as GREEN, the result that routes it to signature.